A self-hosted environment on Claude Platform has a work queue, and that queue can be driven and monitored from a terminal with the Anthropic CLI (`ant`). Four beta commands cover the job, split across two resource names. Under `ant beta:worker` are the actions `poll` and `run`. Under `ant beta:environments:work`, where `work` is a subresource of `environments`, are the actions `stats` and `stop`. Because the names begin with `beta:`, the CLI sends the matching `anthropic-beta` header without being asked.